Priya handles laptop provisioning for a logistics company. A new backend engineer messages her on his first day: he opened Claude Code, typed `/login`, and got the ordinary list of account types. His teammates saw a company sign-in screen instead.

The company runs Claude apps gateway, a service that the organization deploys itself and that signs developers in through its identity provider. Claude Code shows the **Cloud gateway** screen at `/login` when the machine's managed settings point it there. Seeing the standard account picker means that `forceLoginMethod` or `forceLoginGatewayUrl` isn't set in managed settings on that particular laptop.

Since the cause sits on the device, Priya fixes it there: she deploys the managed settings file to the engineer's machine, the step that was missed when his laptop was set up.